For a history documentary, a film crew's research app lets one agent delegate archive summaries to a helper agent. The main agent's replies appear word by word, yet the helper's pane shows no live text. The app reads only the session-level stream of Claude Managed Agents.

With event deltas, the beta feature for live previews of text being generated, a subagent's previews appear on that subagent's own thread stream. The helper's pane needs a connection to that endpoint, which accepts the same `event_deltas[]` query parameter as `GET /v1/sessions/{session_id}/events/stream`:

```text
GET /v1/sessions/{session_id}/threads/{thread_id}/stream?event_deltas%5B%5D=agent.message
```

`thread_id` identifies the subagent's thread, and `%5B%5D` is the percent-encoded `[]`. Because previews are opt-in for each connection, the parameter must be on this request even though the session-level connection already has it. The buffered `agent.message` remains the authoritative text for the summary.